Yusuf's code-review server gets asked for the same source file many times a minute. He wants to return the text and also tell callers they can reuse it for sixty seconds.

The Model Context Protocol (MCP) 2026-07-28 schema lets a response to `resources/read`, the request for one resource URI, carry caching hints beside the data:

```json
{
  "jsonrpc": "2.0",
  "id": "read-resource-with-ttl-example",
  "result": {
    "resultType": "complete",
    "contents": [
      {
        "uri": "file:///project/src/main.rs",
        "mimeType": "text/x-rust",
        "text": "fn main() {\n    println!(\"Hello world!\");\n}"
      }
    ],
    "ttlMs": 60000,
    "cacheScope": "private"
  }
}
```

The file itself travels in the `contents` array. `ttlMs` hints how long, in milliseconds, the client MAY cache the response; with 60000, the client SHOULD consider it fresh for one minute after receiving it. `cacheScope: "private"` allows reuse only within the same authorization context, and caches MUST NOT be shared across contexts.